**Is there any logic to how IAM actions are named on Claude Platform on AWS? I'd love to grant reviewers look-but-don't-touch access without listing dozens of actions.**

There is. Action names follow the AWS `VerbNoun` pattern, as in `GetFile` or `ListAgents`, and the verbs are chosen so that two wildcards draw a clean read-only boundary:

```text
aws-external-anthropic:Get*
aws-external-anthropic:List*
```

Before handing this to reviewers, note that "read" extends to content. `GetFile` lets a principal download file bytes, `GetSkill` lets it download skill content, and `GetBatchInference` lets it download batch results. Anyone holding `Get*` can therefore pull actual data, not only metadata.